Fewer than 28 days of history makes a 28-day velocity, or sales rate, unreliable, and a negative stock figure signals a wrong count that needs a flag. Three other problems get screened alongside those: one SKU appearing under different names, items present in sales records but absent from stock records (or the reverse), and runs of no sales while stock stood at zero. Together these are the five checks that the inventory-planner skill in Anthropic's Small Business plugin performs and reports ahead of any calculation.